Three kinds of trouble in a Cowork task trace back to the workspace tool changes in Claude Desktop v18.19841.1, released 2026-12-01. `pnmtopng` was gone, along with the rest of the Netpbm tools. A Word 2003 XML file might appear as XML or might not convert. A Python script run with `python3` needed a different program if it imported `pyoo`, `unoserver` or `uno`, and that program was `libreoffice-python`.